A campaign plan sized to five hours a week is the first thing that the operations lead receives in Claude Academy's nonprofit marketing example. Those hours are what she has available, and her organization has no marketing staff. The plan that fits them is built by Claude in Claude Cowork, in the tutorial "Plan a year-end campaign with Claude".